**Which identifier goes with which skill type**

A value like "xlsx" identifies a skill from Anthropic, whereas a tagged ID of the form "skill_01XJ5..." identifies a custom skill. When attaching skills to a Managed Agents agent with Anthropic's Terraform provider, the first kind of value is written to `skills.anthropic.skill_id` and the second to `skills.custom.skill_id`. Both attributes sit in the `skills` list of the `anthropic_beta_agent` resource.

```terraform
# Custom skill, tagged ID (truncated example)
skills = [{ custom = { skill_id = "skill_01XJ5..." } }]

# Anthropic skill, identifier
skills = [{ anthropic = { skill_id = "xlsx" } }]
```